# Worked example: reading an agent view screen

A developer building a game runs `claude agents`. Claude Code's agent view, a research preview feature that lists background sessions, takes over the terminal and shows this:

```text
Pinned
  ✽ clawd walk cycle          Drawing the walk-cycle sprite frames          3m

Ready for review
  ∙ jump physics              Opened PR with collision fix                 #2048  2h

Needs input
  ✻ power-up design           double jump or wall climb?                    1m

Working
  ✢ playtest level 3          all checkpoints cleared ×12                in 4m

Completed
  ✻ title screen              menu, options, and credits done               9m
```

**Order.** Rows are grouped by state, and pinned sessions and those that need the developer come at the top. Each has a name, an activity and a time.

**clawd walk cycle.** The animated `✽` says the process is running. The session was created three minutes ago.

**jump physics.** `#2048` is a link to the session's pull request and is unrelated to the state icon. A merge request would use the `!N` form.

**power-up design.** The icon is yellow because Claude asked a question. A permission decision, a sandbox prompt to allow a network host, or an MCP server's request for input would put a session in the same group. So would a command that requires an attached terminal, such as `/install-github-app` or the `/mcp` settings list, in an unattended session.

**playtest level 3.** `✢` identifies a `/loop` session sleeping between iterations, with its run count (`×12`) and countdown (`in 4m`).

**title screen.** A finished session's age freezes, so `9m` is how long the run took.

With the view open, the developer gets a terminal notification when a local background session starts needing input, finishes or fails. The playtest loop runs on a schedule, so it notifies only when it needs input.